Sam built a bundle of Claude Code skills and agents for reviewing a repository. He has been recording its title, version number and purpose in a text note inside the folder, and he wonders whether there is a proper place for that information.

For a Claude Code plugin, that place is the manifest. It lives at `.claude-plugin/plugin.json` inside the plugin's folder and holds the name, version, description and author:

```json
{
  "name": "svg-splitter-review",
  "version": "0.1.0",
  "description": "Reviews the SVG Splitter repo",
  "author": {
    "name": "Lewis Menelaws"
  }
}
```

The manifest is optional. If Sam leaves it out, Claude Code still discovers his components by directory convention, such as `skills/<skill-name>/SKILL.md` and `agents/<agent-name>.md`. If he includes it, `name` is the only required field.